Thirty words is the ceiling for any single sentence in a forecast report, and the average within a report section has to fall below 22. Other caps apply too: asides in parentheses run no longer than eight words, semicolons link at most two clauses, and four or more items leave the sentence for a table or sub-bullets. Looser aims also exist, 18–30 words for an evidence sentence and 12–22 words in general, but the caps take precedence over them. All of this is laid down in the report style guide of Anthropic's clinical-trial-forecast skill.